# Worked example: estimating what web fetch adds to a request

A developer builds a research helper on the Claude API. It uses the web fetch tool, which retrieves full content from webpages and PDFs. One typical request reads two average webpages, one large documentation page and one research paper.

**The tool fee.** There is none. Web fetch carries no additional charge on the Claude API. The bill comes from standard token costs for fetched content that enters the conversation context, so the estimate is a token count.

| Content | Size | Approximate tokens each | Count | Subtotal |
| --- | --- | --- | --- | --- |
| Average webpage | 10 kB | 2,500 | 2 | 5,000 |
| Large documentation page | 100 kB | 25,000 | 1 | 25,000 |
| Research paper PDF | 500 kB | 125,000 | 1 | 125,000 |

The four fetches total roughly 155,000 tokens, and the single PDF accounts for most of them. To avoid pulling in very large content by accident, the developer sets `max_content_tokens` on the tool at a level that suits the use case and budget.

**Checking the estimate.** Messages API responses report fetch activity next to token counts. This `usage` object comes from a request with one fetch:

```json
{
  "usage": {
    "input_tokens": 25039,
    "output_tokens": 931,
    "cache_read_input_tokens": 0,
    "cache_creation_input_tokens": 0,
    "server_tool_use": {
      "web_fetch_requests": 1
    }
  }
}
```

The field `server_tool_use.web_fetch_requests` gives the number of fetch calls, while the token fields show what drives the cost.

**Moving to batches.** The same tool can go into Message Batches API requests. Web fetch calls there are priced the same as web fetch calls in regular Messages API requests.